**Q: I've written plenty of opportunity-and-threat slides. What questions does Anthropic's competitive-brief skill actually pose under those two headings?**

The competitive-brief skill in the product-management plugin (anthropics/knowledge-work-plugins) gives each heading four questions. Opportunities asks where competitor offerings have gaps your team could exploit, what customers are requesting that no one provides well, where competitors are making bets your team disagrees with, and which market shifts could advantage your approach.

Threats asks where competitors are investing heavily, which competitive moves could disrupt your position, where you are most vulnerable, and what a "nightmare scenario" competitive move would look like. Both follow the Strengths and Weaknesses part of the brief and come before Strategic Implications.